**Allow rules in Claude Tag need explicit ports**

A Claude Tag Bundle Domain with the action `{"type": "allow"}` cannot use null to cover all ports; it has to name port numbers, such as `[443]`. The every-port meaning of null is therefore usable only for a rule with `{"type": "block"}`. A Bundle Domain is a network rule of a Bundle, and the field that carries its port numbers in the Claude API's beta Update Bundle Domain request is `match.ports`.